**Surely it's good hygiene to bring our existing EFS Terraform up to date with the newer seven-role file? Our role is `anthropic-efs-ingest`.**

Not in this case. A name like `anthropic-efs-ingest` means your Amazon S3 customer-owned storage setup for Enterprise Frontier Safeguards (EFS, in beta) uses fixed role names. If that setup passed **Test setup**, leave it alone, and leave its storage destination alone as well.

The damage would come from the apply itself. Running a file that creates seven IAM roles inside that setup's Terraform folder deletes the fixed-name roles. Those are the roles through which Anthropic reaches your bucket, so the apply cuts off Anthropic's access. The seven-role file is the one to run for a new bucket.